Each morning, the head of a small IT services firm opens three separate screens to check sales, billing, and support, and the to-dos from his meetings still slip through. Two integrations in Claude for Small Business, Anthropic's set of connectors and workflows, speak to these problems. According to the partner statement on Zoho, with Zoho CRM, Zoho Books, and Zoho Desk an owner can ask one question and get an answer that draws on all three: which deals are stalling, which invoices are overdue, and which tickets need a reply today. For follow-through, the partner statement on monday.com says its connector places items such as post-meeting action items on a board with all the context, assigns the right owner, and keeps track of progress.